**I expected a 204 with no content after deleting a Managed Agents session on Amazon Bedrock. What does success really look like?**

Success is HTTP 200 with a JSON body. A successful call to Delete Session (Amazon Bedrock), the Claude API beta endpoint `DELETE /anthropic/v1/sessions/{session_id}`, returns something like this:

```json
{
  "id": "sesn_011CZkZAtmR3yMPDzynEDxu7",
  "session_id": "sesn_011CZkZAtmR3yMPDzynEDxu7",
  "type": "session_deleted"
}
```

The body confirms that the session was permanently deleted. In this example `id` and `session_id` carry the same value, an identifier that starts with `sesn_`. The `id` field is deprecated, so take the deleted session's ID from `session_id`.